Before switching on the Compliance API in a Claude Platform on AWS organization, make sure the IAM principal is allowed the `UpdateComplianceSettings` action on `Resource: "*"`, since neither method works without it. The programmatic method is a call to Update Compliance Settings using AWS credentials. The Console method needs the Admin role and uses the **Compliance API** toggle at `platform.claude.com/data-controls/compliance`.